The header layer is the Zoom App data access layer built on `X-Zoom-App-Context`, an encrypted HTTP header that Zoom sends when it loads the app's frontend. It provides user identity and meeting context, and the auth it requires is the app's client secret. The architecture guide in the Zoom plugin's zoom-apps-sdk skill reads the header in Express middleware and passes it, with the secret, to `decryptContext`, a decryption function that the guide defines:

```javascript
const contextHeader = req.headers['x-zoom-app-context'];
if (contextHeader) {
  req.zoomContext = decryptContext(contextHeader, process.env.ZOOM_APP_CLIENT_SECRET);
}
```